The `### Source clocks` table records how each data source at a plant keeps time. It is part of the config profile of the Claude for Manufacturing plugin, and the profile's contract describes it as "The highest-risk configuration in the plugin." Each data source gets one row, per `time-config.md`, under five columns:

```markdown
| Source | Timezone | Zone-aware | Observed skew | Checked |
|---|---|---|---|---|
| NetSuite | America/New_York | yes | none | 2026-09-08 |
| MES production export | America/New_York | no, naive | +1h vs NetSuite | 2026-09-08 |
```